On a train, a consultant asks Claude Duet on his phone to find a slide deck on his Mac at home. Before doing so, Claude asks to restrict the conversation to certain devices, and he hesitates over what he is agreeing to.

The first time someone uses their Mac from their phone, Claude asks to limit the chat to their trusted devices. This can't be undone, and he may be prompted to sign in again.

To keep using that chat, he verifies each device every 18 hours with his face, fingerprint, or passkey, or by signing in again. Some features, such as routines, work differently in that chat. Reaching the Mac at all requires "Use this Mac from your other devices" to be on in Settings > This Mac in Claude Duet for Mac.